Viator's listing in the Claude marketplace describes how the Viator app, which searches tours, attractions and experiences, presents what it finds. According to that listing, each result focuses on practical details. The stated reason is comparison: users can weigh one experience against another without jumping between pages or tabs.